**`image.resize(resized_size(*image.size))` in Pillow**

`image.resize(resized_size(*image.size))` scales a Pillow image to the size Claude would give it, ready for upload to the Claude API. The expression unpacks the image's width and height into Anthropic's reference Python helper and hands the result to Pillow. With the helper's default standard-tier limits, an A4 scan of 1075×1520 comes out at 924×1307.

```python
import math


def count_image_tokens(width: int, height: int) -> int:
    return math.ceil(width / 28) * math.ceil(height / 28)


def resized_size(
    width: int,
    height: int,
    max_edge: int = 1568,
    max_tokens: int = 1568,
) -> tuple[int, int]:
    def fits(w: int, h: int) -> bool:
        return (
            math.ceil(w / 28) * 28 <= max_edge
            and math.ceil(h / 28) * 28 <= max_edge
            and count_image_tokens(w, h) <= max_tokens
        )

    if fits(width, height):
        return (width, height)
    if height > width:
        resized_h, resized_w = resized_size(height, width, max_edge, max_tokens)
        return (resized_w, resized_h)

    aspect_ratio = width / height
    lo, hi = 1, width
    while lo + 1 < hi:
        mid = (lo + hi) // 2
        if fits(mid, max(round(mid / aspect_ratio), 1)):
            lo = mid
        else:
            hi = mid
    return (lo, max(round(lo / aspect_ratio), 1))


# image is a Pillow image:
# image.resize(resized_size(*image.size))
```